**Q: I'm new to in-house work. Why would a contracts plugin need a whole skill just for amendments? Can't you read the latest document and be done?**

The amendment-history skill in the commercial-legal plugin of Anthropic's claude-for-legal repository exists because contracts accumulate amendments. Its skill file puts the problem this way: "By the third amendment, nobody remembers what the original said or which version of a clause controls." Two things get lost over time, the original wording and the knowledge of which version of a clause is in force. The skill answers both by reading the base agreement and every amendment in chronological order, then either summarizing what changed across the contract or tracing one provision to its current controlling language.